**My Ruby MCP chatbot printed "[Stopped after 10 tool-use turns]". Did something crash?**

Nothing crashed. In the Ruby client from the Model Context Protocol (MCP) "Build an MCP client" tutorial (docs version 2026-07-28), `process_query` caps its tool loop at `MAX_TOOL_TURNS`, which is 10. When the cap is hit, the method keeps whatever text Claude's last response contained. If that response still includes an `Anthropic::Models::ToolUseBlock`, meaning Claude asked for more tools, the client appends the notice to tell you those tools were not run:

```ruby
response.content.each do |block|
  final_text << block.text if block.is_a?(Anthropic::Models::TextBlock)
end
if response.content.any?(Anthropic::Models::ToolUseBlock)
  final_text << "[Stopped after #{MAX_TOOL_TURNS} tool-use turns]"
end
final_text.join("\n")
```

If the last response requests no tools, you get only its text, without the notice.